Before approving a quarter's work, the tech lead at a cargo-bike leasing firm asks two things about a proposed agent that edits code and opens pull requests: how mature is the capability, and where can it run? The firm has not yet picked a cloud.

The capability is GitHub access in Claude Managed Agents, which mounts a repository into a session sandbox and connects to the GitHub MCP server. Its status is beta, and it uses the beta header `managed-agents-2026-04-01`. The Python calls sit under the beta namespace, as in `client.beta.agents.create` and `client.beta.sessions.create`.

Three platforms offer it: the Claude API, Claude Platform on AWS, and Claude Models on Google Cloud (Anthropic managed). All three carry it in beta, so the choice among them does not change the feature's status.